At a fintech startup, the site reliability engineer already keeps a copy of the `acme/api` repository on a separate mount, `/volumes/warm/api`. She would rather not move it into the folder where Claude Code sessions normally check out code.

The `--repository-folder` flag covers this for runners, the processes that execute cloud sessions in a Claude Code self-hosted environment (public beta, Team and Enterprise plans). It lets a runner at `--capacity 1` use a clone outside `--base-dir`. She passes the clone's real path:

```
--capacity 1 --repository-folder acme/api=/volumes/warm/api
```

The runner resets the clone's tracked files for each session. Each runner needs its own copy of the clone, located at the same path on every runner. She must also either start each runner on a fresh copy or, for a runner in a fixed fleet, pre-lock it to one user's account with `--lock-to-account`.